**Glossary of hill-climb terms**

The terms below belong to `/claude-api hillclimb`, the workflow that repeatedly changes a Claude-powered app and scores it on a fixed eval. Paths refer to the default working directory, `.claude/hillclimb/<flow>/`.

**Analyzer.** The step that reads transcripts and proposes the next change. It receives train traces and no others.

**`approve_each_round`.** The `_state.json` field recording how changes reach the codebase. By default a round's change is applied and the owner reviews the outcome later (`"approve_each_round": false`). Under the alternative, the owner sees the diff and answers yes or no before that round runs.

**`best`.** The `_state.json` entry for the leading round. It is selected by comparison with `goal`, not by reading the headline blindly.

**`change.md`.** A note in each round folder (`v1/`, `v2/` and so on) in which the analyzer says what changed and why.

**`change.patch`.** The companion file in the same folder, containing the diff as actually applied.

**`goal`.** The loop's objective in three parts: a target metric or perf field, a direction, and the metrics that must hold. An example is `{"target": "pass", "direction": "higher", "hold": ["cost_usd"]}`.

**Headline metric.** The metric that leads the report when an eval has several. It is the earliest entry in `metrics` of kind `binary`, or `metrics[0]` if none is binary, so list order matters. It need not match the goal's target.

**Rep.** One repetition of a case within a run.

**Trace.** The complete transcript of one rep of one case, stored as `traces/<id>_rep<k>.json`. Traces are written for all cases, test cases included, even though the analyzer never gets the test ones.